What exactly is the money going to? The founder of a spreadsheet-analysis product has only a monthly total and asks the developer to separate cached input, other tokens, searches and code runs for each Claude model.

The cost endpoint of the Usage and Cost Analytics API (beta) produces that split. With the Python SDK:

```python
client = anthropic.Anthropic()

rows = client.beta.organization.analytics.cost.list(
    starting_at="2026-09-01T00:00:00Z",
    ending_at="2026-10-01T00:00:00Z",
    group_by=["model", "cost_type", "token_type"],
)

for row in rows:
    print(
        f"{row.group.model} {row.group.cost_type} {row.group.token_type}: {row.cost.amount}"
    )
```

For each model, five rows have the cost type `tokens`, one for every token type (`cache_read_input_tokens` is one of them). Three more rows cover `web_search`, `code_execution`, and `session_usage`. Amounts are strings in cents, after discounts and before credits, and `requests` is `null` throughout because of this grouping.